**Writing a Claude API response parser. What reasoning-related content can show up?**

Two kinds of block: thinking blocks and redacted thinking blocks. Both belong to thinking, the feature in which Claude reasons through a problem before answering. Summaries and signatures are part of how these blocks work, and the blocks can be streamed and sent back to the API. The Thinking blocks reference covers each of those points: https://platform.claude.com/docs/en/build-with-claude/thinking/reference/blocks.

Two billing details matter if you log usage. Writing the summary has no charge. A thinking block from an earlier turn that stays in the context is billed as input at the length of the full thinking, not the length of its summary.